Contractors rotate on and off a construction firm's bid-summary tool, and the developer tracks in a spreadsheet who has been handed the secret key. The firm already manages staff accounts in Azure and wants access to Claude decided there as well.

Claude in Microsoft Foundry accepts two kinds of credentials, API keys and Microsoft Entra ID tokens. Entra ID is the fit here, because it lets the firm manage access with Azure role-based access control (RBAC) and integrate with its identity management. Setup has three steps, in order:

1. Enable Entra ID authentication for the Foundry resource.
2. Obtain an access token from Entra ID, for example with the Azure CLI command `az account get-access-token`.
3. Send the token in this header:

```text
Authorization: Bearer {TOKEN}
```

Endpoints keep the format `https://{resource}.services.ai.azure.com/anthropic/v1/*`.